**Unbracketed and gray buttons in a Claude Code mod**

Buttons in a Claude Code mod's interface need not use the default bracketed look. To show `n: Next`, with no brackets and a colored `n`, the mod gives the `Button` element `hotkey: 'n'` together with `plain: true`. To show a gray `Skip` that still has brackets, it sets `dimColor: true`. The JavaScript below stacks both and uses an empty `noop` function as the `onPress` callback:

```javascript
const noop = () => {}

Box({
  flexDirection: 'column',
  children: [
    Button({ key: 'next', label: 'Next', hotkey: 'n', plain: true, onPress: noop }),
    Button({ key: 'skip', label: 'Skip', dimColor: true, onPress: noop }),
  ],
})
```